**Q: So now each test case has two numbers, one from the model judging the answer and one from the syntax check. How do I turn them into a single result?**

A simple approach is to average them. The Claude Academy course "Claude with Google Cloud's Vertex AI" does this in Python inside `run_test_case`, the function that handles one test case:

```python
model_grade = grade_by_model(test_case, output)
model_score = model_grade["score"]
syntax_score = grade_syntax(output, test_case)

score = (model_score + syntax_score) / 2
```

`grade_by_model` is the model grader, and its result holds the number under the `"score"` key. `grade_syntax` is the code grader, which picks the validator matching the test case's format and returns 10 or 0. Adding the two and dividing by 2 gives the final score.